**Span events in Office agents telemetry**

Span events are timestamped markers attached to the spans that Office agents send to a custom OpenTelemetry collector. They capture lifecycle transitions and counter-equivalent signals. Four of the span types have these events:

- `agent.query`: `exception`, and `file_upload` with `file_id`, `mime_type` and `content_category`
- `agent.stream`: `first_token`, `stream_complete`, `stream_error`
- `agent.compaction`: `compaction_start`, `compaction_complete`, `compaction_error`
- `file.upload` (Claude.ai sign-in only): `exception`

`exception`, `stream_error` and `compaction_error` carry `exception.type`. Claude Enterprise organizations and direct-provider deployments (Amazon Bedrock, Google Vertex AI, gateway) can use custom collectors.